Trend 8 of Anthropic's 2026 Agentic Coding Trends Report, "Agentic coding improves security defenses—but also offensive uses," says agentic coding is transforming security in two directions at once. As models become more powerful and better aligned, building security into products becomes easier. The report adds that the same capabilities that help defenders are also capable of helping attackers scale their efforts.